**Streaming deltas from the Claude API are always just text, right? My code appends every delta to one string.**

No, text was not the only kind. According to a reference answer in the evaluation set of the Claude Cookbook's Retrieval Augmented Generation guide, published July 2, 2024, streamed content block deltas, the incremental updates to a content block, came in two types. Text deltas carried updates to text content. Input JSON deltas carried partial JSON strings for tool use inputs, meaning the input that Claude supplies to a tool. Appending both types to the same string would mix JSON fragments into your text. Handle them separately: a client accumulates the partial JSON strings and parses the complete JSON once the `content_block_stop` event arrives.